No errors appear on the dashboard of a white-label tax preparation helper, and every request returns successfully. The vendor serves several accounting firms from one conversation store, each firm with its own unlinked account. When a client moves between firms, the stored Claude Haiku 5.5 chat is replayed under the new firm's account. The developer takes the clean logs as proof that this works.

The logs can't show the problem. Claude Haiku 5.5 responses can include thinking blocks, which hold the model's reasoning. When one is sent by an account that neither produced it nor is linked to the producing account, the API removes the block before the model receives it. The request succeeds without that reasoning.

To keep the reasoning, the service replays each conversation through the account that produced it, or through one linked to that account.